**Claude Code gives me a short login link and it lands on an error. How do I get the long one?**

Turn on `CLAUDE_CODE_FULL_SIGN_IN_LINK`. With this environment variable set to `1`, Claude Code prints the complete login URL. You can put it in your shell or in your user settings, and you need Claude Code v2.1.330 or later. On macOS, Linux or WSL:

```bash
export CLAUDE_CODE_FULL_SIGN_IN_LINK=1
claude
```

A short URL that shows an error is one of the two situations the variable is meant for. The other is automation: if you have a script that pulls values out of the login URL, set the variable so the script receives the full address.